The finance director at a regional chain of veterinary clinics is replacing the software that holds her company's books. She wants a system in which AI can do part of the accounting work alongside her staff, and she would like to find one that runs on Claude. Rillet fits both wishes. It is an agentic ERP listed on Claude Marketplace with the label "Powered by Claude." An ERP (enterprise resource planning system) is the core software where a company keeps its financial records, and "agentic" means that AI agents work within it. Rillet's listing describes the product as "the agentic ERP built for humans and AI agents to run finance together." To look further, she can open Rillet's page among the Claude Marketplace listings, which sets out what the product can do and how to buy it.